**Keeping new numbers off the short Operations page**

Every number printed on the short Operations page has to be a figures row, with its row id carried on the page. On the last day, the Month view must match the full page's month, and any view touched by a normalization needs the Provisional label. Draft wording is barred, and a run with no plant profile must name its assumed zone. The safety label, lockout trigger, four-sentence cap and decision order are verified too. Together these are the checks run before anything is written in the Claude for Manufacturing plugin's morning-plant-pulse skill.